A hospital facilities scheduler asks her AI three different things in one afternoon: which contractor services the lifts, everything known about the east wing renovation, and who a person called Morales is. She wants replies drawn from what the team actually recorded.

The Dazzer plugin in the Claude plugin marketplace has a skill for this, checking-before-answering, which describes how Dazzer answers from what is recorded in the memory that she and her team's AI tools share. It gives each kind of request its own form: one live answer per question, the whole picture for a topic, and the record for a name. Her lift question maps to a single live answer, the renovation to the whole picture, and Morales to a record. The skill also covers anchoring each claim in a returned record, so that what is stated ties back to something the memory gave back.